One quarter is how long a skill can go without anyone loading it before it gets deleted, according to the "Retiring things" rules in the CONTRIBUTING-skills.md template of the anthropics/single-agent-loop-kit repository. Applying that rule means knowing which skills are actually in use on the shared agent, and for that the template points to a command, stating that `/skill-doctor` shows usage.